Allowed websites, on a gateway connection in Claude Tag's Federated agent access, is fixed to exactly the gateway's host. That host is the only one Claude sends the identity token to. The value can't be widened to include more hosts and can't be given a wildcard. For a gateway registered as `gateway.example.com`, the setting covers `gateway.example.com` alone.